**Questions about buckets and storage destinations under Enterprise Frontier Safeguards**

These answers apply to Enterprise Frontier Safeguards (EFS), a beta offering, on Claude Platform on AWS. A storage destination is the connection to your own Amazon S3 bucket that you create in the Claude Console.

*Does granting `DeregisterAccountExternalStorage` let someone delete my S3 bucket?*
Not through that action. This `aws-external-anthropic` action deletes a storage destination, and the S3 bucket is not deleted with it.

*What do I send to find out whether the bucket is receiving data?*
Send test requests without sensitive data to the workspace. When the bucket selection has taken effect, the bucket chosen under **Sealed Safety Data storage** gains new objects under `slab/` or `safeguards-data/slab/`.

*The first object just arrived. Can real traffic start?*
Not yet. Give it 10 minutes from that first new object.

*Is the wait enough if an older workspace already sends data to this bucket?*
No. In a bucket that already receives another workspace's data, new objects don't show that your change took effect. Ask your Anthropic account team before real traffic goes to the new workspace.

*How can I tell who is reaching the bucket?*
Check your own logs. In AWS CloudTrail **Event history** in `us-east-2`, `AssumeRole` calls into the IAM roles from your setup should come from the Anthropic AWS account that your setup file named. The Claude Console's files name `804820989669`. Contact your Anthropic account team if another caller appears.